Getting real-time answers to competitive questions, with no need to switch between tools, is the benefit that one Claude marketplace listing promises to marketers, analysts, investors and strategists. The listing belongs to the Similarweb plugin, which supplies web, mobile app and market data to Claude. It names those four roles in the phrase "Whether you're a marketer, analyst, investor, or strategist."